**Code review: a greeting call in the Anthropic TypeScript SDK**

A pull request adds this call to the Claude API:

```typescript
const client = new Anthropic({
  apiKey: process.env["ANTHROPIC_API_KEY"]
});

const params = {
  max_tokens: 1024,
  messages: [{ role: "user", content: "Hello, Claude" }],
  model: "claude-opus-5-6"
};
const message = await client.messages.create(params);
console.log(message.content);
```

**The `apiKey` argument is redundant.** Taking the key from the `ANTHROPIC_API_KEY` environment variable is already the default. Passing it is harmless, but `new Anthropic()` is enough.

**The objects should carry the SDK's types.** The library defines TypeScript types for every request parameter and response field. Annotate the request as `Anthropic.MessageCreateParams` and the response as `Anthropic.Message`. Docstrings also describe each method, parameter and field, and most modern editors show them on hover.

**Logging `message.content` prints blocks, not the reply text.** Walk the blocks, test `block.type === "text"`, and print `block.text` for those that match.

**The ticket asked for token counts.** Exact usage for the request is on the response as `message.usage`, an object with a shape like `{ input_tokens: 25, output_tokens: 13 }`.

The revised version:

```typescript
const client = new Anthropic();

const params: Anthropic.MessageCreateParams = {
  max_tokens: 1024,
  messages: [{ role: "user", content: "Hello, Claude" }],
  model: "claude-opus-5-6"
};
const message: Anthropic.Message = await client.messages.create(params);

for (const block of message.content) {
  if (block.type === "text") {
    console.log(block.text);
  }
}
console.log(message.usage);
```